**`<route>.<tunnel-domain>` and `*.<tunnel-domain>`**

`<route>.<tunnel-domain>` is the pattern that a DNS name in the server certificate's Subject Alternative Name (SAN) must match in MCP tunnels on Claude Platform (research preview). The server certificate is what the proxy presents during inner TLS. For a route called `wiki`, the name is `wiki.<tunnel-domain>`. The wildcard form, `*.<tunnel-domain>`, covers all routes. The setup component uses a wildcard, so the rule needs attention only with your own PKI.